# Architecture decision record: subagents for an editorial assistant

**Status:** accepted. **Product:** Claude Managed Agents, multiagent orchestration (beta), on the Claude API.

**Context.** An editing agent prepares long articles with help from three specialists: a fact checker, a style editor and a headline writer. Each has its own system prompt and tools. The editing agent often has to send a draft back to the same specialist after reading its notes.

**Options.**

- *Subagents.* The editing agent delegates each task, reads the report and determines the next step itself.
- *Dynamic workflow.* Claude writes a program that orchestrates the agents with no direct involvement from Claude, handing context and results between them programmatically.

**Decision.** Use subagents. Two conditions favor delegation, and both hold here: the agent should follow up after a report, and it needs listed specialists with separate prompts and tools.

**Consequences.**

1. Delegation is one level deep, so the editing agent makes every assignment.
2. Each specialist works in a session thread that our dashboard can list and stream.
3. A session holds no more than 25 child threads at once. Idle threads are part of that number, so an editor who works through many articles in one session must keep track of them. Advisor threads and the threads of workflow runs are exempt.

**Reversibility.** The choice does not shut out the other approaches. Under the `multiagent_20261001` type of the `multiagent` block, a single agent may use subagents, dynamic workflows and an advisor model together, with each turned on or off separately. A later archive-wide cross-check could therefore run as a workflow. This type is not available on Amazon Bedrock.